A claim typed after `/fact-check` in the claude-agent-sdk-demos research agent reaches the prompt through a placeholder named `$ARGUMENTS`. The line that carries it reads "Fact-check the following claim: $ARGUMENTS". Above that line, at the very top of the command file `fact-check.md`, sits YAML frontmatter that describes the command and hints at the input it expects:

```yaml
description: Fact-check claims or verify information
argument-hint: "<claim or statement to verify>"
```